**First week with the Claude API. What's the least-effort way to turn on prompt caching, and do I need a particular model?**

Prompt caching is supported on all active Claude models. The easiest route on the Messages API is automatic caching: add `"cache_control": {"type": "ephemeral"}` at the top level of the request body. In the Python SDK:

```python
client = anthropic.Anthropic()

response = client.messages.create(
    model="claude-opus-5-6",
    max_tokens=1024,
    cache_control={"type": "ephemeral"},
    system="You are an AI assistant tasked with analyzing literary works.",
    messages=[
        {
            "role": "user",
            "content": "Analyze the major themes in 'Pride and Prejudice'.",
        }
    ],
)
```

The system puts the breakpoint on the last cacheable block and moves it forward as the conversation grows. The alternative, explicit cache breakpoints, means placing at least one `cache_control` on individual content blocks, which gives you fine-grained control over what is cached.